William Bondurant, CTO of RAINN (the Rape, Abuse & Incest National Network), frames AI as automation rather than replacement when stakeholders raise concerns about it. He named two concerns and called both very real: headlines about layoffs or replacing people, and the documented danger of using AI in place of humans in crisis intervention. As the builder of the infrastructure that makes human engagement possible, he told Anthropic, his aim is for the technology to do more so that the mission gains human connection.